A research assistant added new functionality to Anthropic's Computer Use Demo and has only tried it by hand. He needs to know where automated checks for it belong and how to run them.

According to the demo's CONTRIBUTING.md in anthropics/claude-quickstarts, tests for new functionality go in the `tests/` directory. They should follow existing test patterns, and `tests/tools/` contains examples to read first. Contributors use pytest fixtures where appropriate. The suite runs with a single command:

```bash
pytest
```

There is one further condition: tests must pass in async mode. That mode is configured in `pyproject.toml`, so the assistant can look there to see how it is set.

His hand testing does not replace this work. Adding tests for new functionality is a step in the project's pull request process, and all tests passing is one of its required checks.